Workspace isolation on Claude Platform ties each request to exactly one workspace and limits it to that workspace's resources. A workspace is a division of an organization for a project, environment or team. The isolated resources include files created through the Files API, Message Batches created through the Batch API, and Skills created through the Skills API. Organization-level requests, such as Admin API requests, are the exception, because they do not run in one workspace.